Students using a math homework helper can press "think harder", which moves the chat from Claude Sonnet 5.5 to Claude Opus 5.5, and the app later drifts back to save money. The developer wants to know which hop loses the work in progress.

The hop up is safe. Claude Opus 5.5 reads Claude Sonnet 5.5's thinking blocks, the reasoning sent back with the history; on 2026-10-14 this move was observed on the Claude API returning `input_transformations` of `[]`, meaning nothing was dropped.

The hop back is not. Claude Sonnet 5.5 cannot read blocks from Claude Opus 5.5, Claude Opus 5, or any Claude Fable or Claude Mythos model. Those blocks are dropped for that request as `model_binding_mismatch`, with a 200. Stay on Claude Opus 5.5 until the problem is solved.